Web pages that never get fetched in Claude Code can trace back to a hook aimed at subagents. In sessions that use the `web-fetch` subagent, a fetch begins with a call to the `Agent` tool, and a `PreToolUse` hook blocking such calls stops it there. Any setup that relies on Claude making the WebFetch call directly, including one with this kind of hook, should disable the subagent by denying `Agent(web-fetch)`.